Launching a first Claude API call written with the Anthropic Java SDK looks different under the two supported build tools. Maven users compile and execute in one line and name the main class on the command line with `mvn compile exec:java -Dexec.mainClass=QuickStart`. Gradle users type `gradle run`, with `mainClass = "QuickStart"` already set in `build.gradle.kts`. Both routes require JDK 25 or later and start the same file, `QuickStart.java`, whose entry point is a top-level `static void main()`.

```kotlin
application {
    mainClass = "QuickStart"
}
```